Brightdeck, a Claude marketplace plugin for creating PowerPoint-compatible presentations, lists two features that concern presenting a deck and revising it. The first is speaker notes, which its listing says are provided on every slide. The second is chat-based refinement: the user can improve the content of slides by talking it through in a conversation.